Searching the Claude Java SDK for a way to use AWS credentials, a developer on a public-library catalog project finds nothing in the one dependency she has declared, `anthropic-java`. She wants Claude to draft book blurbs with access governed by the city's AWS roles.

The missing piece is a second artifact for Claude Platform on AWS, the Anthropic-operated service that uses SigV4 authentication and AWS IAM. She adds `com.anthropic:anthropic-java-aws` beside `anthropic-java`, keeping both at the same version. It supplies `AwsBackend`, which is handed to the `AnthropicOkHttpClient` builder:

```java
import com.anthropic.aws.backends.AwsBackend;

var client = AnthropicOkHttpClient.builder().backend(AwsBackend.fromEnv()).build();
```

Since the backend is built from the environment, `AWS_REGION` and `ANTHROPIC_AWS_WORKSPACE_ID` must both be set; there is no default for either. The resulting client is used like the first-party one, with unprefixed model IDs such as `claude-opus-5-6`.